A callback handler for the Claude Platform OAuth beta that compares the issuer with `auth.claude.com` uses the wrong value. The expected issuer is `https://identity.anthropic.com/users`, which differs from the endpoints' host, and it arrives in the `iss` query parameter, whose presence must be checked too. The redirect to `redirect_uri` after a person approves also returns the app's original `state` for comparison, plus the authorization code for the token endpoint, named `code`.